**Why an Agent SDK agent may be missing its external tools**

A missing installation, a bad credential and an unreachable host are three different problems with the same effect on a Claude Agent SDK agent: one of its tool servers never comes online. The first applies when the server process isn't installed, the second when credentials are invalid, and the third when a remote server can't be reached. Each is a way that an MCP (Model Context Protocol) server can fail to connect, and the place to look is the per-server `status` in the query's `init` system message.